Owen, an account executive, asks Claude in the sales channel to find a customer's latest email in his inbox. A prompt appears, and he asks a colleague whether she sees it too. She doesn't.

This is how Claude Tag asks permission to use personal connectors, the tools a person has set up in their own Claude account. Where the feature is available to the organization, Claude shows a prompt that only the requester can see before using those connectors in a channel. It offers three choices:

- **Allow**: Claude posts responses directly, after a check that holds sensitive-looking ones for review and can miss things.
- **Allow with review**: Claude shows Owen every response to approve before it posts.
- **Don't allow**: Claude does not use his connectors for this request.

On the Enterprise plan, an Owner may have removed one of the two Allow choices.